**Q: How does the clinical trial protocol skill get into Claude.ai? Is it different for an org owner versus a regular user?**

The basic route is the same for both. To use the Clinical Trial Protocol Draft Generation skill in Claude.ai, you download the ZIP file for `clinical-trial-protocol-skill`, review the sample skill thoroughly, adjust it to fit your workflow, and then upload the ZIP as a skill. What differs is where you upload it. An organization owner on a Team or Enterprise plan uses the add button at the top of the organization's skills and plugins. An individual user opens skills in Claude, selects Add, and chooses the upload option.